To detect cut-off guidance, the developer of a factory maintenance planner checks whether the stronger model's text ends with a period. The trick is unreliable, and it cannot work at all when the guidance is encrypted.

The planner uses the advisor tool, a Messages API beta (header `advisor-tool-2026-03-01`) in which an executor model consults an advisor model. The result can report directly why the advisor's sub-call ended. When the tool definition sets `max_tokens`, both `advisor_result` and `advisor_redacted_result` carry `stop_reason`:

```json
{
  "type": "advisor_tool_result",
  "tool_use_id": "srvtoolu_abc123",
  "content": {
    "type": "advisor_redacted_result",
    "encrypted_content": "...",
    "stop_reason": "max_tokens"
  }
}
```

Its values match those of the top-level Messages API `stop_reason`. The typical value is `"end_turn"`, while `"max_tokens"` means that the advisor hit the cap. The field is absent when the tool definition has no `max_tokens`, so parsing code should allow for that.